**Our overnight report job dies with a `ValueError`, but short prompts are fine**

*We generate long reports with `client.messages.create()` in Python, without streaming and with a very high `max_tokens`. Is there really a duration limit I haven't heard of?*

There is, and it lives in the Claude API's Python SDK. When a request is not streamed, the SDK estimates how long it will take, and it refuses any request that it expects to run past roughly 10 minutes by raising `ValueError`. A large `max_tokens` is what triggers the refusal. The guard exists because a non-streaming call leaves the connection idle while it waits for the answer, and idle connections drop. Passing `stream=True`, using `messages.stream()` or explicitly overriding `timeout` suppresses the check.